A research technician is running her lab's single-cell integration while the usual analyst is on leave. The model object exists, but she does not know what training settings to enter or how to see what happened during the run.

The scvi-tools skill in Anthropic's bio-research plugin gives settings for scVI, the unsupervised batch correction model, in its reference `scrna_integration.md`:

```python
model.train(
    max_epochs=200,
    early_stopping=True,
    early_stopping_patience=10,
    batch_size=128
)

model.history["elbo_train"].plot()
```

In this code `model` is an instance of `scvi.model.SCVI`. Training is capped at 200 epochs by `max_epochs`. Early stopping is switched on, with a patience of 10, and the batch size is 128. Once training finishes, the model's `history` holds an entry called `elbo_train`, and calling `.plot()` on it draws the training history for her to inspect.